**A customer has written in for what I think is the third time, and I'm taking over from a colleague. How can I get the backstory through the Chatway plugin before I answer?**

Use `chatway-customer-context`, one of the skills in the Shopify Customer Support by Chatway plugin for Claude. Its purpose is to understand a customer's history, previous issues and past interactions in Chatway before a response goes out. The listing says to use it when someone asks for customer history, repeat issues, account context or a handoff brief. Your case matches two of those: the customer may have a repeat issue, and a handoff brief suits a conversation passing from one person to another.